**Unsandboxed shell commands in Code sessions**

Code sessions in Claude Desktop on third-party (3P) run shell commands unsandboxed in two cases: on Windows, and on Linux when Claude Code's sandbox dependencies are missing. Those commands can reach any host that the network allows. This remains true under the Locked down security profile, the example configuration for air-gapped or maximally restricted environments. An administrator prevents it by turning off Code on the affected devices.